**Proving that a bundle credential works**

A call to an API that requires a Claude Tag bundle's credential has to succeed once Claude Code self-hosted runners sit under the Agent Proxy egress rule (the self-hosted proxy is in public beta). Before trying it, bring up the replacements, using the new unit or pod template, or restarting the orchestrator with the proxy's address if runners are on demand. Cover every kind of session the runners serve, launched from claude.ai/code or from a Slack channel whose environment you have already set, and make sure the bundle applies. The credential request goes inside these test sessions.